The conflict check for the Claude Code VS Code extension consists of temporarily turning off other AI extensions. It is one of the checks to try when the Claude icon isn't visible at the top right of the editor or in the Activity Bar on the left. The others are opening a file, checking workspace trust, and confirming that VS Code is 1.94.0 or later.